**Questions and answers: what changes when extended thinking is on**

Extended thinking is the deprecated Claude API mode that uses thinking type `"enabled"` and a `budget_tokens` value. These answers cover what it alters in a request and what it leaves the same.

*Do I need separate streaming or billing logic compared with adaptive thinking?*
No. The rules for thinking blocks, their display, streaming, and billing are those of adaptive thinking.

*When in a conversation does Claude think?*
Thinking comes at the opening of every assistant turn that you haven't prefilled. Prefilling means writing the first part of the response yourself.

*What if I prefill anyway?*
On a model that accepts prefill, the request goes through with thinking turned off.

*Which `tool_choice` values can I send?*
Two are supported: `auto` and `none`.

*Can I tune sampling as usual?*
Only within limits. While thinking is on, `temperature`, `top_p`, and `top_k` are restricted.

*Can I combine effort with a budget?*
On Claude Opus 4.5 you can, since effort works together with the budget there. Claude Haiku 4.5 doesn't support effort at all. Neither of these two models has adaptive thinking, so both rely on extended thinking.